The Sequence connector, a Claude marketplace integration for Sequence billing and revenue data, offers a feature named "Review credit notes." It lets Claude check credit notes and adjustments alongside their related invoices. The connector has two credit note tools, `getCreditNote` and `listCreditNotes`.